**Q: We ask Claude Sonnet 5.5 in the prompt for a batch of separate JSON objects, one for each product. How do we extract them all, and does this kind of scraping hurt accuracy?**

Keep the last run of values rather than the single last value. As you scan the `text` blocks, consecutive JSON values belong to one run when only spaces, commas or line breaks separate them. The final run is your answer.

Then validate. Confirm the result has the fields you expect, and retry once if it doesn't. A response whose `stop_reason` is `"max_tokens"` counts as failed.

As for accuracy, Anthropic's testing of this parsing approach on Claude Sonnet 5.5 found no change in it, and nearly every response became usable.